A brewery's operations team sketches an agent that reads tank data from an in-house MCP server and then notifies their dashboard when a run finishes. The sketch uses MCP tunnels for the first job and Managed Agents webhooks for the second, on Claude Models on Google Cloud (Anthropic managed).

The two features have different statuses on this platform. MCP tunnels are not supported, so the connection to the tank data needs a different approach or the first-party Claude API surface. Managed Agents webhooks are unconfirmed, meaning not verified either way.

For an unconfirmed feature, the team first checks the feature's documentation page. If there is no such page, or it doesn't name this platform, webhooks remain unconfirmed and should be tested before the dashboard depends on them.